**Q: I'm listing AI Fluency for pK-12 Train the Trainer in our professional development catalog and wrote "copyright Anthropic, all rights reserved." Is that right?**

That line needs two corrections. The copyright on this Claude Academy course has two holders, and the notice reads "Copyright 2026 Anthropic and the American Federation of Teachers." The course is also released under a named license, CC BY-NC-SA 4.0. For your catalog entry on AI Fluency for pK-12 Train the Trainer, name both organizations, give the year 2026, and state the license as CC BY-NC-SA 4.0.